A sticky note on Beatriz's monitor says "don't close the terminal." She's a researcher who gave Claude a long data-cleaning job, and she fears a stray click will throw away the progress.

If the job is a Claude Code background session, the note can go. Background sessions need no open terminal, because a separate supervisor process runs them. Beatriz dispatches the task from agent view, the research preview screen for managing these sessions:

```bash
claude agents
```

She types the task and presses `Enter`. After that she can close agent view, close her shell, or start a new interactive session, and the dispatched work keeps going. The session reappears the next time she opens agent view. Shutting down the machine is different: that still stops running sessions.